An aquarium's exhibit-planning agent has a spending cap and a dozen tools. Its developer has two questions after a rough run: how close did spending get to the cap, and which tool kept failing?

Both answers are in the Inspector, a side panel of the Console session viewer for Claude Managed Agents. The viewer is open to Developers and Admins only, under **Managed Agents** -> **Sessions**. Pressing `d` toggles the panel, which has five tabs: Session, Events, Tools, Resources and Threads.

**Session** holds details, metadata and a chart of cumulative cost against the budget. A budget's amount is in cents, so "500" is $5.

**Tools** lists every configured tool with its call count, failures and median duration. From there she can jump to any call and inspect the one that failed.